**How to contribute a skill or agent to Claude for Legal**

Anthropic's anthropics/claude-for-legal repository consists entirely of markdown and JSON. It is licensed under the Apache License, Version 2.0, copyright 2026 Anthropic PBC. The contribution process is to fork, edit and open a pull request.

**1. Fork the repository** and choose the plugin you are extending.

**2. To add a skill,** create a file at this path:

```
<plugin>/skills/<skill-name>/SKILL.md
```

Give it the frontmatter that existing skills use: `name`, `description` and `argument-hint`. Keep the description under 1024 characters, because it is the trigger signal. The finished skill can be invoked as `/<plugin>:<skill-name>`. If the skill is purely reference material, mark it in this way:

```
user-invocable: false
```

**3. To add an agent,** create a markdown file holding scheduling frontmatter and the system prompt:

```
<plugin>/agents/<name>.md
```

If you want headless deployment, also add a matching cookbook directory:

```
managed-agent-cookbooks/<name>/
```

**4. Validate the cookbooks before pushing:**

```
bash scripts/test-cookbooks.sh
```

This script does two things. It dry-runs every managed-agent cookbook, and it lints orchestrator tool scope.

**5. Push your changes and open the pull request.**